Someone drafting a trial protocol may need to stop in the middle and come back later without redoing finished work. Saved progress files called waypoints, stored under `waypoints/`, make that possible: once the user starts the workflow again, it works out which steps were already completed and picks up at the following step. This resume-after-interruption behavior is part of the design of the clinical-trial-protocol skill, which generates device and drug trial protocols and is published in the anthropics/healthcare repository on GitHub.